To cut clone time at session start in a Claude Code self-hosted environment (public beta, Team and Enterprise plans), match the fix to your setup. A pre-warmed checkout avoids the fresh clone, and if you already provide one, verify the runner is using it. With a `checkout` hook, your hook replaces the runner's clone, so investigate the hook. For a runner that clones and exits after a single session, fetch fewer than the default 50 commits by reducing `CLAUDE_RUNNER_FETCH_DEPTH`.